`client.beta.sessions.retrieve(session.id)` in the TypeScript SDK is the call to poll before archiving or deleting a Claude Managed Agents session, because the queryable status lags slightly behind the `session.status_idle` stream event. Try up to 10 times, 200 ms apart, until the status is no longer `running`:

```ts
let s
for (let i = 0; i < 10; i++) {
  s = await client.beta.sessions.retrieve(session.id)
  if (s.status !== 'running') break
  await new Promise(r => setTimeout(r, 200))
}
if (s?.status !== 'running') {
  await client.beta.sessions.archive(session.id)
}
```

If it is still running after 2 seconds, don't archive; let it settle or escalate.